**Our backend is a mix of TypeScript, Go, Java and some PHP, plus one C# service. If we want Claude to answer in a fixed JSON shape, does each team have to write JSON schema by hand?**

No. The feature you want is structured outputs, specifically JSON outputs (`output_config.format`), and the Claude SDKs accept a native type as the schema:

- TypeScript: a Zod schema
- C#: a class or record
- Go: a struct, which is in beta and goes through `client.Beta.Messages.New`
- Java: a class
- PHP: a class that implements `StructuredOutputModel`

In each language the SDK generates the JSON schema from your type, sends it with the request, and parses Claude's JSON reply back into that type.